`voyage-4` and `voyage-4-lite` are text embedding models from Voyage AI by MongoDB with different priorities. `voyage-4` follows `voyage-3.5`; it is optimized for general-purpose and multilingual retrieval and balances quality with efficiency. `voyage-4-lite` follows `voyage-3.5-lite` and is optimized for latency and cost. Context length is 32,000 tokens for all four, and each supports 256, 512, 1024 (default), or 2048 dimensions. They serve Claude applications as third-party models. A Python call with the `voyageai` package:

```python
import voyageai

vo = voyageai.Client()
result = vo.embed(["Sample text 1"], model="voyage-4", input_type="document")
```